Two accountants at the same company each uploaded a skill to Claude on the Enterprise plan. Tomás's invoice-sorting skill showed up with nothing attached. Lena's expense-summary skill arrived marked **Caution** with a banner, and she figured she was locked out of it.

Both outcomes come from skill and plugin security scanning, which checks new versions for signs of misused access, and both skills can be used. Tomás got a **Pass**: the skill appears with no message at all. Lena got a **Warning**: the skill is marked **Caution**, and the banner says to use it only if she trusts the source.

So Lena's decision is about where the skill came from. If she trusts its author, she can go ahead. Tomás's quiet result has a limit too, since a pass means only that the scan didn't find that kind of misuse, not that the skill is safe in every way.